**Q: Surely Zoom's `room:master` includes everything that `room:read:admin` can read?**

It does not, going by the classic OAuth scopes reference in the Zoom plugin's `oauth` skill (anthropics/knowledge-work-plugins). `room:read:admin` lists several APIs that are absent from `room:master`, including Get Zoom Room sensor data, List all Zoom Room Tags and List released workspaces by timeout. The calendar lookups are also missing from `room:master`: List calendar services, List calendar resources by calendar service and Get a calendar resource by ID. So are the Zoom Rooms background image library APIs, such as List Zoom Rooms background image library contents. The descriptions differ as well, since `room:master` concerns a sub account's Zoom Rooms information and `room:read:admin` concerns all users' Zoom Rooms information.